A goal that inspires and a number that proves it was reached do different jobs, and the OKR framework (Objectives and Key Results) keeps them apart. The aspiration goes into the Objective, which stays qualitative, memorable and directional, names no particular metric, and runs on a quarterly or annual timeframe. The proof goes into Key Results, which are quantitative and measurable, carry a time limit and a clear target, and show if the Objective was met. These definitions come from the metrics-review skill in Anthropic's product-management plugin, published in the anthropics/knowledge-work-plugins repository on GitHub.